**`BetaClaudeTagDeletedSlackChannel`**

`BetaClaudeTagDeletedSlackChannel` is the object that the Claude API's beta Remove Slack Channel endpoint returns to confirm that a Slack channel was removed from Claude Tag. It has three fields: `type`, which is `"slack_channel_deleted"`; `slack_channel_id`, the removed channel's identifier, starting with `slch_`; and `id`, a deprecated field with the same value.

```json
{
  "id": "id",
  "slack_channel_id": "slack_channel_id",
  "type": "slack_channel_deleted"
}
```